**Spring AI's ChatClient in the Java MCP chatbot**

ChatClient is the Spring AI component on which the Java Model Context Protocol (MCP) chatbot example is implemented. Its builder receives a system prompt through `defaultSystem`, the MCP tools through `defaultTools` with a `SyncMcpToolCallbackProvider` built from `mcpSyncClients`, and an advisor through `defaultAdvisors`. The `MessageWindowChatMemory` passed to `MessageChatMemoryAdvisor` maintains the conversation memory.

```java
var chatClient = chatClientBuilder
    .defaultSystem("You are useful assistant, expert in AI and Java.")
    .defaultTools(SyncMcpToolCallbackProvider.builder().mcpClients(mcpSyncClients).build())
    .defaultAdvisors(MessageChatMemoryAdvisor.builder(MessageWindowChatMemory.builder().build()).build())
    .build();
```